**Env var names for overriding the tunnel images in Docker Compose?**

*Claude Enterprise MCP tunnel stack. Images already copied to our registry.*

There are two, `PROXY_IMAGE` and `TUNNEL_CLIENT_IMAGE`, and both go in `.env`. Point them at your copies, and the Docker Compose deployment uses the images in your own registry.

Check how the copies were made. The release should be verified at the public addresses first, then copied by digest with a tool that keeps the digest, such as `crane copy`. If the install is already running, apply the change after you edit `.env`. Ahead of each upgrade, copy the new release's images to the registry as well.